A `compaction` block, which holds the summary from threshold compaction in the Claude Messages API (beta header `compact-2026-01-12`), streams differently from a text block. The client receives three events for it in order: `content_block_start`, one `content_block_delta` carrying the complete summary content, and `content_block_stop`. There is no intermediate streaming of the summary.